Users of a sales-call coaching tool keep asking whether the connection worked after they agree to pay for Claude usage from their company's organization. They click the final button and find themselves back in the tool with nothing said. The developer had expected Anthropic to show a success message. In Linked billing, a beta feature of Claude Platform OAuth, the approval page on `auth.claude.com` shows none: once the person clicks **Link and authorize**, the browser returns to the app without a confirmation screen. If the developer wants users to see an on-screen acknowledgment, the page they return to in the coaching tool is where to put it. Separately, Anthropic emails the customer organization's Admin and Billing members when the connection is made.